**Reaching legal spend, budgets and rates from Claude**

Spend, budgets and rates are covered by five tools in a Claude marketplace plugin for an Enterprise Legal Management platform. On spend, there are `get_spend_overview` and `get_spend_configuration`. Budgets appear in `search_cost_center_budgets` and in `get_matter_spend_and_budget`, whose name joins spend and budget for a matter, meaning a legal matter. Rates have one tool, `search_timekeeper_rates`. The plugin that provides these five is Brightflag, which lets users interact with matter, vendor and spend data within Claude.